In his first week at a software company, Samuel tries to log in to the Claude Console and is sent to his employer's sign-in page. He didn't expect that and asks a colleague whether he clicked the wrong thing. He didn't. His organization has configured single sign-on (SSO) for the Console, an arrangement in which members authenticate through the organization's SSO provider. Members of an organization that has configured SSO for the Claude Console are redirected to that provider when they attempt to log in. The redirect also answers a common question: it's how Samuel can tell that his organization uses SSO for the Console.